**Q: My Swift app is already written against `LanguageModelSession`. Can Claude plug into that, or must I rewrite the model layer?**

Anthropic has a library for this case. Its Apple Foundation Models library is a Swift package that lets you use Claude through Apple's `LanguageModelSession` API, the one your app is built on. Be clear about what kind of package it is, though. It belongs to Anthropic's libraries and integrations, a category that exposes Claude through another framework's API surface instead of the Messages API directly. It is not a general-purpose Messages API client. That role belongs to Anthropic's client SDKs, which exist for Python, TypeScript, C#, Go, Java, PHP, Ruby, and Rust (beta).